**Status of memory imports on legacy Claude memory**

Memory import is the Claude feature that brings memories from another AI provider into Claude. On the legacy memory experience it is experimental and still in active development, so Claude may not always successfully incorporate imported memories. The feature works on the web and Claude Desktop for Free, Pro, Max, Ultra and Team plans, and it isn't currently available for Enterprise plans on legacy memory. Accounts with Memory in Settings > Capabilities, or with a Generate memory from chat history setting, are legacy accounts.